**Worked example: the last day of a rotation with claude-tag-oncall**

Suppose a team uses the claude-tag-oncall plugin for Claude Tag (@Claude in Slack) in its monitoring channel, the standing channel where its alerts land. The rotation changes at the end of the day.

First, an alert bot posts a real failure, several repeats of it, and later a recovery notice. Alerts monitoring, part of the `incident-investigate` skill, investigates the real signal in its thread, folds the repeats into one thread as it would twins or a storm, and leaves the recovery notice in silence, as it does feed chatter. Another alert keeps flapping. The skill flags it, and Claude does not clear it, since flapping and stale alerts are never cleared by Claude.

Next, a colleague reports that a customer has a problem. Ticket triage, also part of `incident-investigate`, applies in the monitoring channel or wherever it is asked for. Claude looks for the root cause in that customer's own failing case and explains it in plain language that the colleague can pass on. It drafts the customer-facing reply, the fix, or both, for a person to review and send. It then follows the thread, nudges it if it goes quiet, and closes the loop with the colleague once the fix is verified.

At shift change, the scheduled `oncall-handoff` routine has already built the summary and posted it as the report; a manual ask would also have started it, and it works from an incident channel as well. The outgoing oncall corrects the report in place. Claude walks the incoming oncall through the open items and notes when they take over. Any trend along the way is shown as a chart, which is the plugin's practice throughout.